A startup founder notices that his team takes a long time to adopt new AI model releases. He wonders how fast a small company has actually managed to move.

One reference point is StudyFetch, a small North American education company that builds its learning platform on Claude. Anthropic's case study reports that StudyFetch implemented new Claude features rapidly, typically within 48 hours of release, and describes the same 48-hour pace for new Claude releases. The word "typically" matters, since the figure describes the company's usual practice and is no guarantee for every launch. The case study calls this an agile approach to innovation and credits it with helping StudyFetch maintain its competitive edge in AI-powered education. It does not detail the process StudyFetch used to reach that speed.